**Does Auto mode just mean Claude runs anything with zero checks?**

No. **Auto** (settings key `auto`) is a permission mode in Claude Desktop's Code tab that removes routine permission prompts, but it adds a check in their place. Ahead of actions such as most shell commands and network requests, a background classifier verifies that the action aligns with what you asked for.

Auto is open to all users on the Anthropic API and needs Claude Opus 4.6 or later, Sonnet 4.6 or later, Haiku 5.5, or a Fable model. Organization administrators can disable it with the `disableAutoMode` key in managed settings. Those are the things to look at if the **Auto** option is grayed out or missing from the mode selector.